**Separate terms vs. asking support: which route gets an external product onto Covered Models with Legacy ZDR?**

It depends on whether your company has a promptable offering, meaning a product where outside people prompt Claude and get open-ended responses.

- **Accept separate terms.** The Verification Portal offers them after approval, once an organization is set to **Customer use**. With a promptable offering, extend the access only to eligible customers.
- **Request the same access without the terms.** Ask your account team or Anthropic support. Only companies with no promptable offering can go this way.

Both routes let the product use supported Covered Models (models that require data retention) under Legacy zero data retention (Legacy ZDR). Pick one before Finish setup of the Enterprise Frontier Safeguards (beta) application, since you can't reverse **Customer use** yourself.